An order-status assistant built on the Claude Messages API might answer without ever calling its lookup tool, or might print the call into its reply as text so that nothing runs. Both failures are known quality risks of having Claude respond with no thinking. If the request sets `thinking.type` to an off value, such as `"between_tools"` on Claude Sonnet 5.5 or `"disabled"` on Claude Opus 5 (each at `high` effort or lower), turning off thinking is a possible cause.